Marcus maintains a bare-bones arithmetic tool for a quality-control assistant in a machine shop. The answers come out right, yet he cannot tell how, because the tool has no square root or rounding.

The Claude Cookbook "Tool evaluation" notebook (September 10, 2025; Python, Anthropic SDK) shows him: it requires the agent to describe its steps in `<summary>` tags. In the sample report, the agent (loop set to `claude-sonnet-4-6`) worked around a similarly limited calculator. It split calculations into basic arithmetic, took square roots with `**0.5`, and rounded manually. For a standard deviation it computed the mean, then the variance, then:

```python
(57.95918367346939)**0.5
```

For the pH task, with logarithms unavailable, it used the known approximation log10(3.5) ≈ 0.544, got 4.456 and rounded to 4.46. Reading the Summary entries for his own tasks tells Marcus which steps his tool performed and which the agent did without it.